**Briefing: what survives a Claude Security fix run**

*Subject.* The Claude Security plugin for Claude Code builds suggested patches in a temporary area called the patch working ground. Anyone who plans to read results after a run should know that this area is deleted.

*What is removed.* At the end of a fix run, the script `patch_artifacts.py` clears the whole working ground. It first removes every `scratch-F<n>` workspace. Next it removes the `patch-<ts>` directory, which takes `patches.json`, the prepared `findings/` and the raw diffs with it. Last, it removes the parent `.claude-security-run/` directory, but only when nothing else remains inside.

*Limits on the cleanup.* Each removal is fenced to that exact layout. If a path cannot be removed, the script prints a warning, and the run does not fail.

*What remains.* Only the products in `<report dir>/patches/` are left behind: the `F<n>.patch` patches, the `F<n>.md` notes, the `PATCHES.md` index and `patches.jsonl`.

*Two similar names.* `patches.json` is the working record, and the cleanup deletes it. `patches.jsonl` is a product and stays. It holds one record per unit, a unit being one selected finding. Each record has the fields `id`, `status`, `base`, `patch`, `note`, `claims`, `untested`, `tests_run`, `reviewed_paths`, `attack_paths`, `attempts`, `confirmed`, `diffstat`, `apply_check` and `decline_reason`. The value of `base` is the revision that every patch applies to.

*Practical consequence.* A script that consumes fix results after the run should read `patches.jsonl`, since `patches.json` is among the files the cleanup removes.